A team issues a new GitHub token for a repository that a Claude Managed Agents session mounted earlier. The mounted repository is a resource of that session, and the Go SDK writes the new token onto that same resource. Two values go into `anthropic.BetaSessionResourceUpdateParams`: the session's ID and the token as an ordinary Go string. The beta method that receives them, together with the repository's resource ID, is `client.Beta.Sessions.Resources.Update`.

```go
params := anthropic.BetaSessionResourceUpdateParams{
    SessionID:          session.ID,
    AuthorizationToken: "ghp_your_new_github_token",
}
_, err = client.Beta.Sessions.Resources.Update(ctx, repoResourceID, params)
```